When debugging what Claude Code sent to the model and what came back, its beta OpenTelemetry traces can show request text on the `claude_code.llm_request` span. The model's reply appears as `response.model_output`. The opening 500 characters of the full system prompt appear as `system_prompt_preview`. System reminders found among that request's new messages appear as `system_reminders`. All three are gated by `OTEL_LOG_USER_PROMPTS` on top of detailed beta tracing, which you enable with `ENABLE_BETA_TRACING_DETAILED=1` and `BETA_TRACING_ENDPOINT` and keep out of production. Interactive CLI sessions need an allowlisted organization. The fields lie outside the stable schema, and values over 60 KB (the default limit) are cut.